The advisor tool on the Claude API assigns two roles to two models. The executor is the faster model of the pair. The advisor is the higher-intelligence model, and its job is to give strategic guidance mid-generation, that is, while the response is still being produced. Anthropic released the tool as a beta on April 9, 2026, and told developers to include the beta header `advisor-tool-2026-03-01` in their requests.